**Policy drift and the policy-monitor skill**

Anthropic's GitHub repository anthropics/claude-for-legal contains a Privacy Counsel Plugin, `privacy-legal`, and one of its skills, policy-monitor, exists to keep a company's privacy policy current with what the company actually does.

The skill rests on an observation about direction. In its account, privacy policies drift from practice one way only: practice moves forward and the policy stays behind. It gives three illustrations. A privacy impact assessment (PIA) approves a new data category. A data processing agreement (DPA) is signed with a subprocessor that is not listed anywhere. A triage result marks a new use case conditional on a disclosure that the policy doesn't yet make. Months later, someone reads the policy and finds that it no longer reflects what happens.

Two modes address the problem. The first is a weekly sweep of saved PIAs, DPA reviews and triage results, looking for drift that has already occurred. The second is a direct query about a practice that the team proposes to start.

Gaps that a sweep finds fall into two classes. A gap is REQUIRED when the policy misrepresents current practice. It is ADVISABLE when the policy is silent on the practice.

The website privacy policy is not the only thing that can fall behind. The skill treats it as one surface among several and says that binding commitments also live in at least four more places that regulators scrutinize for inconsistencies: cookie consent banners and the consent management platforms (CMPs) behind them, app store privacy labels, in-product consent flows, and sector-specific notices. Its instruction on this point is "Sweep the surfaces, not just the document."